**Setting up a replay harness to find what's invalidating our Claude thinking blocks. What makes a capture trustworthy?**

Two conditions matter: where you record and whose key you replay with.

Record at the HTTP layer. The Claude API's preserved-thinking check runs on the request as you sent it. A capture rebuilt from ORM rows or domain objects hides the re-serialization that the check catches, so the replay can look fine while production breaks.

Replay with a key from the organization that produced the capture. A conversation captured in another organization still has its thinking blocks dropped, but the drop isn't diagnosed, and it teaches you nothing about whether your harness edits history.